"Notes for professor" is the closing section of the cohort summary that the `/semester-handoff` skill writes in the legal-clinic plugin of Anthropic's claude-for-legal repository. It holds three kinds of note. The first flags any case that raised concern about student performance, for closer supervision. The second names cases where the outgoing student is willing to stay on consult. The third records patterns across handoffs, such as early deadlines clustering in certain practice areas, which suggests front-loading ramp (onboarding) exercises on those areas.